# Review notes: a deploy skill and a reviewer subagent for Claude Code

This pull request adds a `/deploy` skill and a custom reviewer subagent. A skill is a markdown file of instructions or knowledge. A subagent is an agent that you or Claude spawns on demand to work in fresh, isolated context.

**1. Make `/deploy` user-only.** Deploying has side effects, so please add this line to the skill's frontmatter:

```diff
+disable-model-invocation: true
```

With it, the skill runs only when someone names it, and it loads nothing and uses zero context until then.

**2. Separate the two style skills.** Both descriptions read roughly "helps with code style." Claude picks skills by comparing the task with their descriptions, and overlap like this may cause it to load the wrong one or skip the one that would help. Typing `/<name>` selects a specific skill, but clearer descriptions address the automatic case.

**3. Shorten the reviewer's `skills:` field.** It lists five skills. Each listed skill has its full content loaded into the subagent's context at launch rather than on demand. Unlisted project, user, and plugin skills remain available, since the subagent can discover and invoke them through the Skill tool.

**4. Reconsider `omitClaudeMd`.** A subagent normally starts with its own system prompt, the listed skills, CLAUDE.md and git status, and whatever the lead agent passes in the prompt. Because this definition sets `omitClaudeMd`, the reviewer starts without the user, project, and local CLAUDE.md files, which is where our conventions live. The built-in Explore and Plan agents are a different exception: they start with neither CLAUDE.md nor git status.